Beta is the status to plan around when an app uses Claude from Apple's Foundation Models framework, whichever model it selects. `claude-fable-5-2` and `claude-sonnet-4-6`, for instance, have the same standing, since no model is outside the beta. The feature runs on the Claude API by way of the Messages API. It is known as Apple Foundation Models support, provided by the Swift package Claude for Foundation Models, whose APIs might change before the beta ends.